Gainsight (Customer Communities), the Claude marketplace plugin also called the Gainsight Community MCP, connects a Customer Community to Claude. Its listing says that users can review moderation queues, browse leaderboards and audit community structure with it. The listing adds that these tasks can be done "without waiting on a custom export."